# Worked example: a document review agent with workflows (Managed Agents, Python SDK)

A team needs several hundred contracts summarized with Claude Managed Agents (beta). It already has a stored agent, `reviewer`, and an environment, `env`. It creates a coordinator that can use dynamic workflows.

```python
lead = client.beta.agents.create(
    name="Review lead",
    model="claude-opus-5-6",
    system="For a large set of documents, start a workflow run that reviews them in parallel.",
    multiagent={
        "type": "multiagent_20261001",
        "subagents": {"type": "enabled", "predefined_agents": [reviewer.id],
                      "inline_agents": {"type": "disabled"}},
        "workflows": {"type": "enabled", "predefined_agents": [reviewer.id],
                      "inline_agents": {"type": "disabled"}},
    },
)

session = client.beta.sessions.create(
    agent=lead.id, environment_id=env.id,
    budget={"type": "limit", "max_list_cost": {"amount": "2500", "currency": "USD"}},
)
```

**Enabling the feature.** The pairing of `multiagent_20261001` with `"workflows": {"type": "enabled"}` is the switch. It is a setting on this agent and is distinct from the `Workflow` tool in Claude Code.

**What the agent can now do.** It may write a workflow, a program that puts many agents to work phase by phase and merges their results. The server executes it as a background workflow run, during which the lead can carry on or finish its turn.

**Sticking to the reviewer.** Inline agents are ones that get defined on the fly. Disabling them under both `subagents` and `workflows`, with the reviewer listed in both places, restricts the work to the named agent. The same settings preserve the listed-agents-only behavior when an agent is migrated from the older `coordinator` type.

**The budget.** Every agent in the run draws tokens, which is why the session has a limit. The amount is in cents, so `"2500"` is $25.

**Geography pins.** If `reviewer` pinned `model.inference_geo`, the lead would need the same value. Mixed pins in a roster fail with a 400 validation error on save, and also when a session-create `model` override changes a pin.